**A deliberately boring task for testing effort in Claude Code**

Comparing Claude Code's low, default and max effort levels calls for a task that is boring on purpose, so the levels have room to differ, and it has to be worded identically in all three sessions. The exercise asks Claude to write a script that turns a CSV file into JSON and then to test it. The test data is a small file called `sample.csv` whose header row reads `name,team,start_date`. Claude is told to save the finished script in the session's folder under the name `csv_to_json.py`.